An aquarium supply shop runs two calculators on Claude Sonnet 5.5, both with adaptive thinking. The stocking calculator uses structured outputs, where the response text is JSON matching a schema. The older filter-sizing calculator can't use them and asks for JSON in its prompt. The owner wants to know what raising effort, the control for how much the model thinks, from `high` to `xhigh` will do to output tokens.

The answer differs for each. With structured outputs, Claude Sonnet 5.5 uses more output tokens at `xhigh` than at `high`, and reaches its highest accuracy on multistep tasks.

With prompt-requested JSON, total output tokens stay about the same as at `high`. The working that the model often writes in the response text moves into its thinking. At `xhigh` the JSON then nearly always comes back alone, though not in every response, so a tolerant parser remains useful.